To pass a one-time message to a long-running Claude Code agent, a person can put the text in `./STEER.md`. The content is surfaced to the agent once, and afterwards the file's content is cleared. The hook responsible for this show-then-clear behavior is `.claude/hooks/steer.sh`, part of the example config in the `claude-code-config` directory of Anthropic's repository anthropics/cwc-long-running-agents.